A technical writer has just joined a company that runs its planning in Linear. She has two needs in her first week: finding and reading the written material in the tracker, and looking up an answer without paging through reference text by hand. She already works with Claude and asks whether it can reach either.

Three tools in the Linear connector for Claude are relevant. For documents, the connector provides `list_documents`, which lists them, and `get_document`, which retrieves one. For searching documentation, it provides a separate tool, `search_documentation`.

All three appear among the 22 tools on the connector's page in the Claude marketplace on claude.com. That tool list includes create and update tools for issues and projects, while its two document tools are the list and get tools named here.